Two kinds of upload reach a franchise-management product that summarizes agreements with Claude through the Claude API. Some are single short agreements. Others are huge contracts, or a master agreement with a pile of related amendments. The developer wonders which cases justify the extra step of working piece by piece.

The technique in question is meta-summarization: split the text into chunks, summarize each chunk separately, then merge those summaries into one. It becomes essential in two situations. One is a document that exceeds Claude's context window, the amount of text the model can take in at once. The other is summarizing multiple related documents together, as with the master agreement and its amendments.

For a document that fits within the context window, meta-summarization is not strictly necessary. It can still be worth trying there, because it often captures important details that a single-summary approach missed.